An analytics consultant is scanning the operations that an integration exposes for a client, and a few names with "remove" and "replace" in them make him stop. He wants the full set that touches dashboards, and he wants to know whether his client's saved work is at stake.

Sisense MCP, the connector between Claude and Sisense analytics, has nine dashboard tools:

```
loadDashboard
createDashboard
addDashboardWidgets
removeDashboardWidgets
replaceDashboardWidgets
addDashboardFilters
addDashboardNarration
updateDashboardTitle
updateDashboardRowHeight
```

Users of the connector can open an existing dashboard or build one from charts in the chat, then filter it or add an AI summary. Those dashboards are drafts in the chat and are never saved to Sisense. The listing also states that the connector never creates, edits or deletes dashboards, widgets, models or data, which answers his worry about saved work.